`wait_20261101` is a tool tied to async tools, the Claude API feature in which an application answers a slow tool call right away and sends the result later. The feature depends on the model. When the Models API shows `async_tools.supported` as `false` for a model, that model returns a 400 error for any request that includes `wait_20261101`. The same error follows from a request with a `tool_result` block marked this way:

```
status: "running"
```

A `true` value removes that cause, though the API can still reject the request for another reason.